**Computer use versus browser use: same eligibility on the Claude API?**

*Both are client-side, and my browser use requests succeed in a HIPAA-enabled org. So both are covered?*

Only computer use is HIPAA eligible. In the Claude Messages API, the computer use tool (`computer` toolset or tool) is eligible for both zero data retention (ZDR) and HIPAA readiness. Its screenshots and files are captured and stored in your environment, not by Anthropic.

The browser use tool (`browser` toolset) is also client-side and ZDR eligible: Anthropic does not run browser actions or retain page content beyond standard API handling. It is not covered under HIPAA readiness, though, and requests that include it are not blocked. A successful request therefore proves nothing about coverage.